Gareth keeps `DO_NOT_TRACK` set in his shell profile and runs Claude Code v2.1.330. His attempt to publish a React component library to claude.ai ends with a message that it can't publish, and he wonders whether the variable has to go.

An update lets him keep it. Publishing a Design System artifact with `/design-sync` requires Claude Code v2.1.334 or later, or v2.1.329 or later with feature-flag fetching on. On v2.1.334 or later, any of these can stay set:

```text
DISABLE_TELEMETRY
DO_NOT_TRACK
CLAUDE_CODE_DISABLE_FEATURE_FLAGS
```

There is one condition. To publish with one of them set, `ANTHROPIC_BASE_URL` must be unset or point at `api.anthropic.com`. Gareth updates Claude Code, checks that variable, starts a new session and runs `/design-sync` again.